The handoff record that `cma-dispatcher` (anthropics/anthropic-cli) writes on a claim consists of the sandbox pod's UID and its worker's restart count. It is written only after the pod has collected the CMA work item, so a claim never records a handoff that did not take. The ack to the work queue waits for this record. An acked item never comes again, and a dispatcher restarted with the claim unrecorded would judge the pod holding the session token stale and suspend it mid-turn.